Drew Dennison, co-founder of the cybersecurity company Semgrep, offered a forecast in Anthropic's case study: as software development becomes more accessible, less experienced engineers will generate more AI-written code. He asked how that code can be kept secure, and his answer had two parts. Security tools should be embedded directly in the AI's generation process, and there should also be verification systems that audit code in the chain of thought.